IdP-managed auth, the identity-provider option of Enterprise-managed auth for Claude connectors (Team and Enterprise plans), ties connector access to the identity provider. Deprovisioning someone there removes their connector access at the same time. A session that already exists is a separate matter: it ends only when the connector's access token expires or is revoked.